Jobs in a print shop's order queue carry nothing but the ID of a file uploaded for Claude. The worker has to tell PDF proofs from PNG logos, and staff want to see a readable name beside each job.

The Files API keeps that information as metadata, meaning descriptive details about the stored file. In the Python SDK, pass the ID to `client.files.retrieve_metadata` and read two attributes from the result:

```python
file_info = client.files.retrieve_metadata("file_011CNha8iCJcU1wXNR6q4V8w")
print(f"Filename: {file_info.filename}")
print(f"MIME type: {file_info.mime_type}")
```

`file_info.filename` gives staff the name, and `file_info.mime_type` gives the worker the MIME type, the label for the file's format. The shop does not need a separate lookup table for either value. `client.files` requires SDK 0.124.0 or later with no beta header, and the Files API is absent from Amazon Bedrock and Google Vertex AI.